At a university whose organization has connected its Slack Enterprise Grid, Tomás wrote a check that asks the Claude API about each faculty's workspace. For the new School of Music workspace the check crashed on a 404, although he had only coded for an empty result.

That 404 is expected. On Claude Tag's beta List Slack Workspaces endpoint, `GET /v1/organizations/claude_tag/slack_workspaces`, a workspace belonging to a connected Enterprise Grid returns 404 until that workspace has been set up. The general rule for a lookup with `slack_workspace_id` is different: `data` is empty when the workspace is not set up. Tomás's check therefore has to handle both outcomes, an empty `data` array and, for a workspace of the connected Grid, a 404 status.